"Do not rely on memory from earlier in the conversation." That instruction applies when Claude is about to write an IP practice profile: it should first go back over the portfolio, templates, playbook and open source (OSS) policy the user provided in Part 3 of the setup interview. The profile should keep the user's phrasing where possible, because it is meant as a readable, editable account of their practice rather than a config file. Both directions appear in the cold-start-interview skill of the ip-legal plugin in Anthropic's claude-for-legal repository.